**All I want is for my Claude agent's commands to execute on our machines. I assume that means deploying the full self-hosted Managed Agents stack?**

It doesn't. For that need, Claude Managed Agents has self-hosted sandboxes: you host the workspaces where the agent's tools run, and Anthropic continues to run the service (the API, the agent loop and storage).

Self-hosted Managed Agents asks considerably more of you. You run and secure a server, its database and your sandboxes, and installing every release is your job. Some features are also available only on Anthropic's hosted service. Take on that work when you must store agents, sessions and session history yourself, or when model calls must go to a provider that you choose, such as Amazon Bedrock.